**Q: One of our services calls Claude Opus 4.5 on an Anthropic-operated platform and another reaches it through a partner-operated one. Can I assume both lose the model on the same day?**

You can't assume that. Claude Opus 4.5 is deprecated on Anthropic-operated platforms, and Anthropic's Model deprecations page gives the retirement date and the recommended replacement. Partner-operated platforms decide their own retirement schedules, so plan the two services separately.

When you migrate, remember that Claude Opus 4.5 is the only extended-thinking-only model with support for the effort parameter, where effort is paired with the `budget_tokens` thinking budget. The default effort level differs by model, so set it explicitly on the replacement.